**Locating the point where cached messages stop matching**

To find where cache hits will end after a new question, scan the history from the top and stop at the first thinking block (Claude's returned reasoning). Messages miss the prompt cache from that spot onward, because a user message that isn't a tool result removes every earlier thinking block. This behavior is called stripping. It is the Claude API default for Claude Haiku 4.5 and, where a platform still serves them, for Claude Sonnet 4.5, Claude Sonnet 4, Claude Opus 4.1 and Claude Opus 4. Thinking block clearing can change that default.